Usage credits, the pay-as-you-go option for continuing past included limits on Claude Pro, Max, and Ultra plans, are not limited to chat. They apply to Claude conversations and to Claude Code terminal usage. Activity in the two interfaces is added together, so a subscriber's combined usage across Claude and Claude Code is what counts toward the limits.